Someone who needs to choose an outside lawyer for a particular legal matter may want to know whom in-house counsel would recommend. One plugin in the Claude marketplace is built for that purpose: it draws on The L Suite's insights and rankings to help match a specific matter with suitable outside counsel. That plugin is named TopCounsel by The L Suite.